Between creating a Claude API Message Batch and reading its output, a PHP program has to wait for processing to finish. The way to wait with the Claude PHP SDK is to fetch the batch again and again by its ID and compare its status with `'ended'`. The fetch is `retrieve()` on `$client->messages->batches`, and the status is `processingStatus`.

```php
$latest = $client->messages->batches->retrieve($batch->id);

if ($latest->processingStatus === 'ended') {
    // finished: read the results with resultsStream()
} else {
    // not finished: call retrieve() again later
}
```